**Q: We finished migrating and want to delete the old identity provider from our Claude parent organization. What goes away with it?**

Deleting it removes its domain routing and its group-to-role mappings, and disconnects its directory (the users and groups it synced through SCIM). Users who were members only through that directory are removed at the next sync of a remaining directory. Its domains generally keep their Require SSO settings, so route them elsewhere first. You can't delete the parent organization's only identity provider; you can turn off its SSO or directory sync instead. These rules cover the multiple identity providers beta for parent organizations enrolled in centralized management, on Enterprise plans and Claude Platform.